A sixth-grade teacher asks Claude for a quick check on unit rates during a short lunch break. He wants to know what is coming, and he has no use for a report on how it is being assembled.

Anthropic's `k12-check-for-understanding` skill addresses this directly. It tells Claude to keep the teacher posted in a sentence or two, in a teacher's words: the topic, the grade, what students will be asked to do, and what the teacher is getting. The skill's machinery stays invisible in every message, progress notes included. That covers its steps, lookups and connectors, learning components, the checks it runs, and file names and formats. The skill gives a model update: "I'll ground this in the standard and the common errors for it, then build the check and a guide for reading responses". It rules out wording like "Reading the math build guidance required by Step 0."